Priya has just joined a small integrations team and has been told to connect the company's internal tools to one of Zoom's product areas. Before she writes any code, she wants a single list of every call she could make, without reading through a whole documentation site.

The Zoom plugin has such a list for Revenue Accelerator. It is a partner-built Claude plugin for planning, building and debugging Zoom integrations, kept in the anthropics/knowledge-work-plugins GitHub repository. Its rest-api skill includes a reference file named `revenue-accelerator.md`:

```
partner-built/zoom-plugin/skills/rest-api/references/revenue-accelerator.md
```

The file describes itself as the authoritative endpoint inventory for the Zoom Revenue Accelerator API, and it mirrors the official Zoom API Hub OpenAPI document for that product area. Priya can scan its tables, grouped by tag, for each operation's method, path, summary and operation ID.